**Q: I heard You.com doesn't show ads. True?**

True, as Anthropic's customer story on You.com tells it. The story describes You.com, a research and productivity platform that uses Claude and other large language models, as committed to a user-centric, ad-free experience, and it says this approach was resonating strongly with users. Bryan McCann, You.com's CTO, described the effect on users' time: "Users accomplish tasks in minutes that used to take hours of searching and scrolling." According to the story, that shift drives user satisfaction and positions You.com as a trusted, efficient alternative in search and productivity.